The Compliance API's Security posture results response (`GET /v1/compliance/organizations/{organization_id}/security_posture`) does not always yield the same counts as the Security posture page. One reason is coverage: some controls that the page counts are left out of the response, so both the passed number and the total can come out lower. Another is timing: every request evaluates all controls again, as does every page load. A setting can change between the two, or it can be read successfully for one and fail to be read for the other.